**A five-word prompt and the request around it**

"Generate a PDF invoice template" is all the user message has to say when `claude-opus-5-6` is asked for an invoice layout through the Claude API. The rest of the Python SDK call supplies the token limit, the code execution tool and the Agent Skill that handles this format:

```python
response = client.messages.create(
    model="claude-opus-5-6",
    max_tokens=16000,
    messages=[
        {
            "role": "user",
            "content": "Generate a PDF invoice template",
        }
    ],
    tools=[{"type": "code_execution_20260521", "name": "code_execution"}],
    container={
        "skills": [{"type": "anthropic", "skill_id": "pdf", "version": "latest"}]
    },
)
```

The Skill at work is the Anthropic-managed one whose `skill_id` is `pdf`, requested at its latest published version.